A lab-notebook app runs one agent session per experiment and wants a panel showing only that experiment's files. The developer's first idea is to fetch everything and guess ownership from filenames.

Claude Managed Agents (beta) offers a direct filter. The Files API endpoint `GET /v1/files` accepts `scope_id`, set to the session ID, and returns the files associated with that session. Using this filter requires the `managed-agents-2026-04-01` beta header, so the call goes through the beta client and passes the header explicitly. In Python:

```python
files = client.beta.files.list(
    scope_id="sesn_abc123",
    betas=["managed-agents-2026-04-01"],
)
for file in files:
    print(file.id, file.filename)
```

The CLI command is `ant beta:files list`. The parameter is named `scopeId` in Java, `scopeID` in PHP, and `ScopeID` in C# and Go.